A travel company is building an internal admin panel where staff can add AI assistants, see which ones exist, open one, edit its prompt and retire it. The developer needs to know which HTTP call sits behind each button.

Claude Managed Agents stores each assistant as an agent: a persisted, versioned object that holds the model, system prompt, tools, MCP servers and skills. Five REST endpoints manage agents:

| Button | Operation | Request |
|---|---|---|
| Add | Create | `POST /v1/agents` |
| Overview | List | `GET /v1/agents` |
| Open | Get | `GET /v1/agents/{id}` |
| Save edits | Update | `POST /v1/agents/{id}` |
| Retire | Archive | `POST /v1/agents/{id}/archive` |

Update uses `POST` on the same path that get reads with `GET`. Agents have no delete operation, so the panel can't offer a delete button. The retire button deserves a confirmation step, because archiving an agent is permanent.